Sixty seconds is how long each call, even `navigate`, takes to fail once a page has become unresponsive, for instance by opening an alert, confirm or prompt dialog. Thirty seconds is how long `navigate` waits when a script replaces the page before its document is parsed. A navigation triggered by a click or page script can make the following read fail once or return the old page, leaving the model to read again or wait. These unhandled cases are listed for the example driver in the Browser Toolset Quickstart of anthropics/claude-quickstarts.